On a new hire's first morning at a game studio, the IT technician wants to put her into the workspace that the narrative team uses. His onboarding tool already calls the Claude API to list a workspace's people, and he wonders whether adding someone needs a different address.

It does not. Create Workspace Member in the Claude API uses exactly the path that List Workspace Members uses, and only the HTTP method changes:

```
GET  /v1/organizations/workspaces/{workspace_id}/members   (List Workspace Members)
POST /v1/organizations/workspaces/{workspace_id}/members   (Create Workspace Member)
```

So the technician keeps the URL that his tool already builds, fills in the narrative team's `{workspace_id}`, and sends it as a POST. The path ends at `/members`, with no `{user_id}` segment after it.